Skill and plugin scanning is the Claude Enterprise feature that checks third-party skills and plugins for malicious content, but it doesn't apply to every Enterprise organization. Organizations using customer-managed encryption keys (CMEK), zero data retention (ZDR), or HIPAA configurations are excluded. In those organizations, skills and plugins install without the added scan.